# The Guardrails of the `/ai-inventory` Skill

The `/ai-inventory` skill belongs to the ai-governance-legal plugin in Anthropic's claude-for-legal GitHub repository. It keeps a per-system inventory for the EU AI Act, recording each AI system's role (such as provider, deployer or importer) and its risk tier (such as prohibited, high-risk, limited or minimal). Role and tier are assessed per system, not per company.

Four guardrails limit how Claude may do this work: never classify silently, keep the `[verify]` tags, flag substantial modification, and don't declare obligations from a table. The first two concern what the lawyer sees when a classification is made.

## A visible walk-through

Classification happens through a walk-through that updates a record's `role`, `tier`, `role_basis` and `tier_basis` fields. The skill instructs Claude to keep that walk-through visible to the user. It also forbids auto-classifying from a system description, so a line such as "Filters inbound CVs against job criteria" is not enough for Claude to assign a role or tier on its own.

## Tags that remain in the output

The one-sentence basis for a tier cites the article or Annex entry that matched and carries a verification tag. The skill's sample record shows the form:

```yaml
tier: high_risk
tier_basis: "Annex III(4)(a) — employment, recruitment selection [verify against current AI Act text]"
```

Claude is told not to strip `[verify]` tags from its outputs. In the skill's words, the tags "are not hedging — they are the point." This matches the plugin's README, which describes every output as a draft for attorney review and not a legal conclusion: a lawyer reviews, verifies and decides.